**Sizing a prompt edit to the evidence**

How large a prompt change should be depends on the number of eval cases exhibiting the problem, however vivid any one failure looks. A sound proposal for a Claude-powered app names its supporting traces and writes the behavior into the prompt in general terms, without copying text from the failed cases. Rebuilding an entire prompt on one example lowers scores more often than any other mistake in eval hill-climbing, and goes by the name overgeneralizing from one case.